Copying a call that adds a workspace member and editing it into a removal requires swapping the two IDs. With the Claude Admin API's Python SDK, adding and listing lead with the `wrkspc_...` ID, whereas changing a role and removing lead with the `user_...` ID. Claude Console administrators run the add, update and remove calls using an access token in `ANTHROPIC_AUTH_TOKEN`, after unsetting `ANTHROPIC_API_KEY`. The methods are on `client.organization.workspaces.members`.

```python
client = anthropic.Anthropic()

client.organization.workspaces.members.add(
    "wrkspc_01JwQvzr7rXLA5AGx3HKfFUJ",
    user_id="user_01WxYzAbCdEfGhJkMnPqRsTu",
    workspace_role="workspace_developer",
)

client.organization.workspaces.members.remove(
    "user_01WxYzAbCdEfGhJkMnPqRsTu", workspace_id="wrkspc_01JwQvzr7rXLA5AGx3HKfFUJ"
)
```